A support agent needs somewhere to look up a known fix, check which plan a customer is on, and read what has been said on a ticket so far. Anthropic's agent-sdk-workshop repository supplies all three for its customer-support breakout exercise: documented fixes in a knowledge base, plan tiers and history in customer records, and complete ticket threads. These come bundled as the breakout's mock data.